A network engineer is reviewing outbound rules for the machines that run his company's Claude Code sessions. The rules are still wide open from early testing. A proxy now sits in front of internal services, and he wonders how much he can close.

With the self-hosted Agent Proxy (public beta, needs Claude Tag), which runs in the company's own network, the runner by default registers and polls through the proxy. Claude Code on the runner also sends the session's requests to the proxy, and that includes Anthropic API calls. In the default setup, then, the runner's registration, its polling, and the session's requests all have the proxy as their destination.

A session can reach whatever its runner's egress rule allows, so an open rule leaves routes that avoid the proxy. He should limit each runner's egress rule to the proxy.